Something went wrong while Dmitri, a blind computer science student, let Claude Code run his assignment's test suite. He needs to know whether a command broke, the connection failed, or Claude is simply waiting for him.

In screen reader mode, Claude Code starts each problem or prompt with a spoken label that tells these cases apart:

- `tool error:` means a tool failed.
- `error:` means an error in the conversation, such as a failed API request.
- `warning:` is a warning from Claude Code, such as a switch to a fallback model.
- `Permission Required:` is a permission prompt waiting for his answer.
- `Cost:` is the session cost summary printed when Claude Code exits, if his account shows costs. Costs are not announced per turn.

Dmitri can search his terminal's scrollback for any of these labels. He turns the mode on with `export CLAUDE_AX_SCREEN_READER=1` in Bash or Zsh.